**Retrying a task that AI failed before**

A failed attempt with an AI reflects its abilities at the time of that attempt. Capabilities continue to shift and improve, and AI can often handle a task today that defeated it earlier, so the same request is worth another run on the newest model. This is the main point of "Find the limit," a lesson in Claude Academy's beta course AI Fluency for Scientists.